**Q: `user.id` in Claude Code's telemetry is a hash of my Claude account, right? It changed after I wiped my home directory, which seems odd.**

It isn't tied to your account, which explains the change. Outside Claude apps gateway sessions, the OpenTelemetry attribute `user.id` is a random anonymous identifier that Claude Code generates on first run and persists in `~/.claude.json`. It contains no personal information and is not derived from your Claude account. Deleting that file makes Claude Code produce a new, unrelated value on the next run. No setting controls the attribute.

Sessions signed in to a Claude apps gateway through `/login` are the exception: there, `user.id` is the identity provider (IdP) subject. For account-level identity when authenticated, look at `user.account_uuid` or `user.account_id`.